**New to this. What's a working curl command to watch a session thread's events on Anthropic's own API?**

Use the beta Stream Session Thread Events endpoint of the Claude API at `api.anthropic.com`. Set `SESSION_ID`, `THREAD_ID` and `ANTHROPIC_API_KEY` in your shell, then run:

```bash
curl https://api.anthropic.com/v1/sessions/$SESSION_ID/threads/$THREAD_ID/stream \
    -H 'anthropic-version: 2026-10-21' \
    -H 'anthropic-beta: managed-agents-2026-04-01' \
    -H "Authorization: Bearer $ANTHROPIC_API_KEY"
```

This is a `GET` request with no body. The `anthropic-version` header is `2026-10-21`, the `anthropic-beta` header names the Managed Agents beta `managed-agents-2026-04-01`, and the API key travels as a bearer token in `Authorization`. The response is a stream of server-sent events for that one thread.